**Troubleshooting skill recordings in Cowork (Claude for Mac)**

These entries cover recording a skill, in which Claude builds a custom skill from a video of you doing a task. Recording exists only in Cowork in Claude for Mac on Pro, Max, Ultra, and Team plans.

**Claude asks for permissions, and macOS wants a restart.** Both can happen at the first recording. Allow Accessibility, which enables tracking of the mouse and keyboard, and Screen recording, which makes the screen visible. Restart Claude if macOS asks. The app should also be updated to its latest version before you record.

**The recording ended before the task was complete.** A session lasts about 10 minutes. The capture bar, which marks the recording as active and tallies captured steps, begins a countdown with about a minute to go. Reaching zero has the same effect as clicking "Done": recording stops and Claude receives what was captured until then.

**The proposal card offers "Update" instead of "Save."** Claude reviews each recording in a new Cowork task. When the recording overlaps a skill that you already have, Claude proposes changes to that skill, and the card identifies which one. Choose "Update" to apply them or "Dismiss" to discard them. A new skill is marked NEW and offers "Save" or "Dismiss." Expand Content on the card to read the proposal first.

**The video can't be found afterward.** Neither the video nor the audio is retained. A set of screenshots from the session is kept, and you can see it by expanding the Recorded demonstration step in the task.

**The screenshots are gone.** They are stored in the Cowork task, so deleting that task removes them.